**Handoff note: the release bot prototype**

Marek, you are taking over the prototype, so here is its current state. It is the Python client from the Claude Managed Agents async tools tutorial, unchanged. Managed Agents is in beta under the header `managed-agents-2026-04-01`, and the agent uses `claude-opus-5-6` with one custom tool, `deploy`.

**What it does.** Async tools let us message the agent while a tool call is open. This branch of the event loop is the core:

```python
case "agent.custom_tool_use" if event.name == "deploy":
    # Run the tool in the background
    threading.Thread(target=deploy, args=(event.id, event.input)).start()
    send_message("While that runs, draft the release note.")
```

The arrival of the call's event launches the tool on a thread. The helper `send_message` posts a `user.message` event right away, and the `deploy` function sends a `user.custom_tool_result` event when the work finishes. We get the release note draft from the same session and do not have to wait out the deploy.

**What you will see.** The printed agent messages usually cover the draft and the deploy outcome. Some runs may miss one, so do not build on both being present.

**What it assumes.** There is a single `deploy` call, there is no budget, and nothing else waits on the client. Permission outcomes go unchecked, which limits it to tools on `always_allow`. That is the default for custom tools created through the API.

**What remains before it goes into our application.**

- Replace `run_deploy`, the stand-in that only sleeps and returns "Deployed to staging.", with our deployment code.
- Add failure handling. An event stream that ends early is one of the cases that we have to cover ourselves.
- Keep the path that sends an error result when a deploy fails, because a call stays open until it has a result.